**Will uploading images once lower the token count?**

No. An image costs the same tokens in a Claude API request whether it is sent inline or by reference, so a conversation heavy with images needs another remedy, such as downscaling them before first use. Referencing helps with a different fault. If an app re-encodes an upload or re-fetches a URL each turn, the bytes can shift, and models with preserved thinking (Claude Mythos 5.2 and Sonnet 5.5 among them) lose the reasoning after the shifted content. The feature for that case is the Files API and its `file_id`.